Within about 60 minutes, a technical founder can have an agent running on a recurring schedule, according to the launch-your-agent skill's design notes in cma-primitives.md. The notes treat "runs without you" as the proof that a Claude Managed Agent is a worker and more than a chat. One call to `POST /v1/deployments`, with cron, timezone and initial events, creates the scheduled deployment that delivers this. Before relying on the schedule, the founder is advised to fire a manual `run`, which starts immediately through `POST /v1/deployments/:id/run`.